Weeks can pass after the last workspace stops using a bucket, and its status will be unchanged unless you act. For customer-owned Amazon S3 storage in the Enterprise Frontier Safeguards (EFS) beta, you either put the bucket back to use by selecting it for a workspace, or you delete the storage destination. Either action ends the status called **Draining**. When you can't delete the destination, consult your Anthropic account team first, before taking away Anthropic's access.